**Q: Merging a 10x dataset with a Smart-seq2 dataset is a case for sysVI rather than plain scVI, right?**

Right, according to the sysVI reference (`batch_correction_sysvi.md`) in the scvi-tools skill of Anthropic's bio-research plugin. Its table comparing the two models lists sysVI (System Variational Inference, an extension of scVI) as the recommended choice for 10x versus Smart-seq2. The same table recommends sysVI in two more scenarios: cross-study integration, where data from separate studies are combined, and atlas-scale integration. These recommendations match the purpose the reference gives for sysVI, which is integrating data across major technological or study differences. The remaining scenarios in the table, such as different samples from one technology, go to scVI.